Priya runs a small travel agency and uses Claude to draft itineraries. She wants the assistant to be able to look things up on the web as it stands today and pull information out of the pages it finds. Nimble is one option for this. It is a connector listed in the Claude marketplace on claude.com, and its listing sums it up as "Real-time web search & extraction for AI agents". The two halves of that line match her two needs: search finds pages, and extraction pulls the data from them. To set it up, Priya goes to the listing page at https://claude.com/marketplace/plugins/nimble-connector and selects "Add to Claude", which opens in a new tab.